A research assistant for market analysts holds long conversations, so its developer wrote a routine that deletes the oldest turns. Some of those turns contain a web-crawl call that is still in progress.

The crawl uses async tools on the Claude Messages API: its first `tool_result` has `status: "running"`, and later blocks deliver output. The API reads a call's state only from the conversation, so the trimming routine has two rules to respect:

- While the call is running, keep the call and all its results in `messages`.
- After the call has ended, keep the call and its first result for as long as `messages` contain a later result of that call.

For example, if the crawl's final result is still in the history, the original call and its first running result must be there as well.